The `does not support async tools` error names the model that blocks session creation in Claude Managed Agents (beta, header `managed-agents-2026-04-01`). That model can be the agent's own, as it stands after any configuration overrides. It can also belong to any predefined agent that the agent lists, even one that the session never starts. The advisor's model isn't checked. To clear the 400, choose a model that supports async tools or omit `async_tools`.